**Where did the older models go in Claude Code's `/model` picker? And why doesn't "More models" have a number?**

They're under "More models", at the bottom of the picker. Claude Code 2.1.321 (November 9, 2026) reworked the `/model` picker so that "More models" is an unnumbered row placed below every other row. When you open it, the older models appear underneath it, and the rest of the list is not renumbered. The numbers beside the other rows therefore stay the same whether or not you have the older models showing.